No Kubernetes runs at a small 3D-printing shop, just one server with Docker. The owner's developer wants every customer's model-repair job to get a clean container, and had started writing a loop by hand to watch for new jobs.

Claude Managed Agents (beta) covers this with the spawn-script setup for self-hosted sandboxes, which works on any platform. A poller on the host claims work from the environment's queue, so the custom loop is unnecessary. The `ant` CLI starts it:

```bash
ant beta:worker poll --on-work ./spawn.sh
```

For each work item that it claims, the poller calls `spawn.sh` once. The script, which the developer writes, launches a sandbox for that one session, for example with `docker run`. Each session thus runs in a fresh sandbox, which can have its own filesystem, resource limits, and network controls.